**The one OAuth URL that depends on the member's device**

A laptop that is off the corporate network cannot reach a sign-in page hosted only on that network. This matters in Claude Enterprise, because one call in the OAuth flow for an MCP server behind an MCP tunnel comes from the member's browser instead of from Claude. The URL it targets has to be on the public internet or on a corporate network the device has joined. That URL is the authorization endpoint.